Anthropic credentials are exposed to whatever Terraform provider runs with them, and a provider installed from an unofficial address could read them. For that reason, users of the Anthropic Terraform provider should check the address they install from. Anthropic recognizes exactly one official source address, and a configuration names it like this:

```terraform
source = "anthropics/anthropic"
```

With that value in the configuration, `terraform init` fetches the provider from the Terraform Registry.